A developer building a spreadsheet-formula assistant sizes the output limit to fit a typical reply, which is a formula and two sentences. That number accounts only for what the user reads, and the harder requests involve a lot of reasoning first.

In the Claude Messages API, thinking, the work Claude does on a problem before answering, counts toward `max_tokens`. The limit has to leave room for both the thinking and the answer. Hidden thinking text can make this easy to overlook, since the response leaves that text out by default. A request with the Python SDK that allows for both:

```python
response = client.messages.create(
    model="claude-opus-5-6",
    max_tokens=16000,
    thinking={"type": "adaptive"},
    messages=[{"role": "user", "content": prompt}],
)
```

Here 16000 is shared between the reasoning about a difficult formula and the short reply that follows.